# State Machine Specification: Budget States in a Claude Managed Agents Client

**Scope.** This specification covers a client that drives a Claude Managed Agents session created with a budget, which is a cap on the session's consumed list cost. It defines three client states and the signals that move between them.

## RUNNING

The agent is working. Ahead of every model request, the platform compares consumed list cost with the cap and pauses the thread if the cap has been reached. The client does not enforce the cap itself.

## CAPPED

*Entry:* a `session.status_idle` event with `stop_reason: budget_reached`. It is the third and final event of a budget pause, and a `session.usage` event always comes immediately before it. The session is idle: it has not been terminated, and it does not keep overspending.

*Exit:* an accepted update to the session's budget. The paused work resumes automatically, so the client returns to RUNNING without sending any event. A new cap is valid when it exceeds the consumed list cost, whether it is higher or lower than the old cap. Removing the budget with `"budget": null` is the other exit.

## AWAITING_TOOL

*Entry:* a `session.status_idle` event with `stop_reason: requires_action`, meaning that a thread is waiting on a tool ask such as an approval or a custom tool result.

*Overlap with the budget:* if one thread waits on a tool ask while another is paused at the cap, the session reports `requires_action`, not `budget_reached`. Being in AWAITING_TOOL therefore does not prove that every thread is under budget. The client answers the ask in the normal way, because settling it triggers no model request.

| Session-level `stop_reason` | Client state | Client action |
|---|---|---|
| `budget_reached` | CAPPED | Change or remove the budget |
| `requires_action` | AWAITING_TOOL | Answer the tool ask |